A small brewery's developer ran a link from Claude to a batch-tracking tool on one server with Docker Compose. He is shutting it down for now, may rebuild it next season, and wonders which files are sensitive and which he can keep.

In a Docker Compose deployment of MCP tunnels on Claude Platform, in research preview, private keys and certificates live in `data/`. The tunnel token's location depends on the setup flow: it is in `data/tunnel-token` for the programmatic flow, and in the shell environment for the manual flow. After stopping the stack and archiving the tunnel, he removes the stored files:

```bash
sudo rm -rf data
```

The `config/` directory and `docker-compose.yaml` hold no secrets. Since he plans to re-provision, he can keep both; otherwise they could be removed too.